**Why the Claude apps gateway refused the 5.6 models**

Requests for Opus 5.6 or Sonnet 5.6 through the Claude apps gateway were refused after Claude Code 2.1.354 (December 21, 2026) until an admin added them under `models`. The gateway remained on the 5.5 models because the two new ones were excluded from `auto_include_builtin_models`. That release also covered the case where a model list permits the old default but not the new default: the old default is kept instead of the list's first entry being chosen. The setting with that behavior is `enforceAvailableModels`.